A small-dollar payment demand or a routine collection doesn't need a row in a matter log, since not every demand letter becomes a tracked matter. All demand letters also share one workflow shape, regardless of what happens to them afterward. For those that do turn into matters, a cross-link from the matter's `matter.md` file is enough to reach the letter, and the drafting history remains alongside it. On these three grounds, the litigation-legal plugin in Anthropic's claude-for-legal repository keeps its `demand-letters/` folder apart from its `matters/` folder.